**Pre-build checklist: an executor that can ask for help**

Use this list before you build a Claude API agent that handles routine steps with one model and refers difficult choices to another.

- [ ] **State the goal.** You want lower spend without giving up a frontier model entirely. A multimodel strategy on Claude Platform does this by teaming a lower-cost model with a frontier model, with most tokens billed at the lower-cost model's rate.

- [ ] **Name the roles.** The executor is the model that escalates hard decisions. The advisor is the model that those decisions are escalated to.

- [ ] **Write down what counts as hard in your application.** For a data-analysis agent, a hard decision might be choosing between two contradictory readings of a dataset. Those are the cases that the advisor should receive.

- [ ] **Shortlist candidates for the lower-cost side.** Claude Haiku 5.5, the latest Haiku model, is the suggested starting point when you need the lowest latency and price. Claude Sonnet 5.6, the latest Sonnet model, is the suggested starting point for speed and capability on well-scoped coding, agent and enterprise workloads.

- [ ] **Review what changed in those versions.** Anthropic documents breaking changes and behavior differences for both Claude Sonnet 5.6 and Claude Haiku 5.5. Claude Haiku 5.5 also brings new features.

- [ ] **Prepare an evaluation set.** Test with your actual prompts and data, compare accuracy, response quality and edge-case handling across the candidates, and then weigh performance against cost.